A doctoral student has a thesis chapter in Google Docs that her supervisor has marked up with suggested changes. She would like a second reader, but she is protective of her wording and does not want the text rewritten. She wants notes left on the chapter, plus help dealing with the suggestions already waiting there.

Claude can take part in this kind of review once Google Docs is connected to it through the Google Docs listing in the Claude marketplace. Besides editing text, Claude can leave comments on a document, and it can respond to suggestions in it. The student adds the connection from the listing with "Add to Claude" and links the chapter, since Claude works on documents that a user links to. She then asks Claude to leave comments where the argument is unclear and to respond to her supervisor's suggestions.